Priya builds an internal assistant for a structural engineering firm, where Claude views and edits calculation notes during code execution. Sometimes an edit fails, and her dashboard shows only "something went wrong", which tells the engineers nothing.

Her app calls the Claude API's beta Create a Message endpoint (`POST /v1/messages`), and the reason is already in the response. When a `text_editor_code_execution_tool_result` block reports a failure, its `content` is an object of type `text_editor_code_execution_tool_result_error`. The `error_code` takes one of five values: `invalid_tool_input`, `unavailable`, `too_many_requests`, `execution_time_exceeded` or `file_not_found`. Next to it sits `error_message`, which is a string or null, so her display code needs a fallback for the null case.

```json
{
  "type": "text_editor_code_execution_tool_result_error",
  "error_code": "file_not_found",
  "error_message": null
}
```

Priya maps each of the five codes to a readable label and appends `error_message` whenever it holds text.